Taokeh is accounting software made for Malaysian small businesses. Its coverage includes double-entry books, invoicing, stock, payroll and SST. Taokeh also has a connector listed in the Claude marketplace, summarized there as "Accounting and payroll for Malaysian small businesses," which links Claude to one company's books in Taokeh.